**Where Claude Code agent teams work best**

Agent teams, an experimental Claude Code feature that runs several instances under a lead session, are most effective when parallel exploration adds real value. The four strongest use cases are:

* **Research and review**: teammates investigate different aspects at once, then share and challenge each other's findings.
* **New modules or features**: each teammate owns a separate piece.
* **Debugging with competing hypotheses**: teammates test different theories in parallel.
* **Cross-layer coordination**: frontend, backend, and test changes each go to a different teammate.